**Q: What does "linked workspace" mean on Claude Platform, and does an existing one have to be rebuilt to get Enterprise Frontier Safeguards?**

A linked workspace is a workspace tied to one customer's user profile. In general you don't need to rebuild it: you can turn on Enterprise Frontier Safeguards (EFS) in the linked workspace through the Admin API, using a credential that can attach storage.

There are exceptions. A workspace on Legacy zero data retention (Legacy ZDR) can't have EFS turned on, so you create a new linked workspace and move the customer's traffic there. A new linked workspace, made in the Claude Console, is also the route if the bucket-attach request returns `baa_confirmation_required`. If the customer uses a key, send nothing through the workspace until that key is attached.